In Anthropic's privacy-legal plugin, the `cold-start-interview` skill directs Claude to map every term of the company's data processing agreement (DPA) template to the answers the user gave in the interview, and to raise the deltas, meaning the places where the two disagree. Its sample question reads: "you said 72-hour breach notification but your template says 'without undue delay' — which is the real position?" The skill lives in the claude-for-legal repository.